Tomasz builds internal tools for a logistics firm. His app signs in to Zoom without trouble, yet every request for phone data is rejected. He wonders how authorization can succeed while the calls still fail.

The Zoom Plugin, a partner-built Claude plugin in the anthropics/knowledge-work-plugins repository, addresses this case in its Zoom Phone troubleshooting guide: OAuth works, but API calls fail with 401 or 403. Three checks are given.

Scopes come first. The required scopes must be present, and the app must have been re-authorized; the guide names both conditions together, so Tomasz confirms both. The second check is the access token, which must be current, meaning that the refresh flow works. The last check is that the right app type and account context are used.

A completed OAuth flow therefore leaves three things for Tomasz to inspect: scopes with re-authorization, token freshness, and app type with account context.